**Vocabulary: four terms in a Linked billing back end**

With Linked billing, customers pay for the Claude usage in your product through their own Claude organization. It runs on the Claude API through Claude Platform OAuth, a beta service whose endpoints, parameters and behavior can change. Four terms recur during setup.

**Operator service account.** A service account is a non-human account in your Claude organization, and your back end calls the Claude API as one. The account chosen as an OAuth app's operator is the only one that can bill that app's linked customers. No two apps share an operator.

**Customer access token.** This is a customer's own OAuth access token. A request that uses it counts as the operator service account but can bill that one customer only. The alternative is for the operator to send its own credential and name the customer's user profile.

**Default workspace.** Requests made with customer access tokens run in this workspace, which belongs to your organization. You may pick any workspace that isn't archived and that has the operator service account as a member. The built-in workspace named **Default** is always a valid pick, since every service account belongs to it.

**Federation rule.** The operator service account authenticates to the Claude API through this rule. It is distinct from client authentication, which proves to `auth.claude.com`, Anthropic's authorization server, that a request comes from your app. Client authentication has an **Expected audience** that client assertions carry in their `aud` claim. A federation rule with a blank audience usually ends up with a different one, and in that case the back end needs two JWTs.